# Briefing: goals and pace reports in the commerce-agents merchant agent

**Subject.** How the `performance-insights` skill in Anthropic's GitHub repository anthropics/commerce-agents handles targets that an operator has stated.

**Trigger.** A target mentioned in the conversation, or one held in `recall_memories`, changes a summary into a pace report. The agent is not to supply a target of its own when the operator has stated none.

**Contents of a pace report.** It gives the figure so far, the share of the period that has elapsed, and what the rest of the period must average. All three are computed from returned figures.

**Data.** The first read is `get_business_snapshot` for the period in question, which returns headline figures, alert counts and the prior period through `compare_to` and the change percentages. `query_metrics` then supplies one metric over time, restricted to a segment if the question is about part of the operation. Should a series come back empty, as an error or under another metric name, it is reported as unavailable, along with the question left open.

**Showing the working.** Anything the agent calculates from returned data, such as a shortfall, a run rate or a sell-out date at the current pace, appears next to its inputs.

**Placement.** Projections go in the text, as do single-date values and differences between two series, accompanied by the comparison used and the one caveat that alters the reading. `present_metrics` takes measures that a tool returned in this conversation, each with its segment. Where the movement has an operational origin, the last chip hands off to the flow that acts on it.

**Memory.** Seasonal patterns the operator has stated are recalled before a swing is called unusual. Goals or patterns stated during the flow are stored with `save_memory` so that later summaries can pace against them.